Zoom API rate limits apply per account and not per app, according to the Zoom plugin's rate-limits reference in Anthropic's knowledge-work-plugins repository. All users and all apps on an account draw from the same limits. One heavy app can therefore impact the others, and upgrading the account increases the limits for everyone on it.